**Q: We use a library released after the model was trained. My understanding is that pasting its docs into Claude Code helps for that request but the model doesn't keep any of it. Have I got that right?**

You have. Lydia Hallie's July 7, 2026 article on Claude Code notes that a library that didn't exist at training time isn't in the weights, the model's fixed parameters. Put the docs in context and Claude will use them, but the article calls this "steering, not teaching." Prompts and context steer the prediction without adding anything to the weights, so the docs influence only that request and the underlying model does not retain the information.